A warehouse IT administrator, Grace, is scripting her mailbox so that messages from a freight carrier get a star. She has the whole message in hand and is unsure what to pass to the starring call: the object itself, the subject line, or something else.

In the email-agent demo from anthropics/claude-agent-sdk-demos, listeners are TypeScript files whose `handler` receives a `ListenerContext`, the object that performs actions. Its email methods take an `emailId` string, and the examples fill it with the email's `messageId`:

```typescript
export async function handler(email: Email, context: ListenerContext): Promise<void> {
  if (!email.from.includes("carrier.example")) return;

  await context.starEmail(email.messageId);
}
```

The other email actions declare the same `emailId` parameter: `archiveEmail`, `unstarEmail`, `markAsRead`, `markAsUnread`, `addLabel` and `removeLabel`, with the last two also taking a label. For an `email_labeled` event the message is nested, so the call becomes `context.starEmail(data.email.messageId)`.